An administrator has listed a vendor's plugin for the engineers at her company and asks two questions: who turns on Claude Code's plugin analytics, and will the vendor's plugin be able to record events through it?

Plugin analytics come from the `telemetry` mod, and the CLI seats it itself. It is present on every build whose own analytics are on, and nowhere else.

Its service is limited to two groups: the plugins bundled with the CLI and the official ones, such as those from an official marketplace. Every other caller's rows (events recorded with `$.telemetry.log`) and marks (feature uses recorded with `$.telemetry.mark`) are refused. Being listed by an administrator does not change that, so unless the host holds the vendor's plugin as official, its rows and marks are refused with a reason.